**Our team runs Claude Code with telemetry disabled. Will it still generate the customer ZDR eligibility code for us?**

It won't. The Claude Code prompt that writes the zero data retention (ZDR) eligibility check for your end customers (your platform's customers) doesn't work with telemetry off. It also fails to work when Claude Code runs through a cloud platform or through a Claude apps gateway.

In a setup free of those three conditions, first run:

```text
claude update
```

Then, in the repository that builds your requests, enter this prompt:

```text
/claude-api customer-zdr-eligibility
```

Keep the real data out of the session. End-customer names and Anthropic's eligibility list must not be pasted into Claude Code.